**MCP SDK Tier 1, 2, 3: what do they mean?**

The labels come from SEP-1730, a Model Context Protocol (MCP) proposal created on 2025-10-29, and each describes a level of SDK support.

- **Tier 1, "fully supported":** the SDK implements the full protocol and is well supported.
- **Tier 2, "commitment to be fully supported":** the SDK is an established implementation that is actively working toward full protocol support.
- **Tier 3, "Experimental":** the SDK is early-stage or specialized and is exploring the protocol space.

Tier 1 is therefore the highest level and Tier 3 the lowest. These are the definitions as accepted in that proposal, which has Final status and does not reflect later protocol changes.